**Should I offset Claude's y values by the height of the address bar and tab strip?**

Leave them alone. The Claude API's browser use tool (`browser_toolset_20260801`) measures coordinates in viewport pixels, meaning the pixel space of a full-viewport `screenshot`. The origin is the top-left corner of the rendered page, and no window frame or desktop surrounds it.

A `zoom` call keeps that frame as it is. The `region` Claude asks to zoom into is expressed in full-viewport pixels, and so is any coordinate Claude sends after viewing the zoomed image. The adjustment you may need is scaling: if you shrank a screenshot before returning it, scale coordinates back up by the inverse of your factor.